**Matching two 2026 models to Python SDK releases**

Someone tracing when Anthropic's Python library picked up its early 2026 models will find two dates worth noting. On 2026-02-17 the SDK added a Sonnet model under the ID `claude-sonnet-4-6`, and that release was 0.80.0. On 2026-04-07 it added support for a preview model named `claude-mythos-preview`, and that release was 0.90.0. The Bedrock Mantle client shipped on the same April date, but in the following release, 0.91.0.